# How to Prepare for an Attorney Review Before Certifying Compliance

This guide is for non-lawyers using the regulatory-legal plugin from Anthropic's claude-for-legal repository. The plugin's gap-surfacer skill tracks gaps, meaning places where a company policy falls short of a regulation.

**1. Expect a role check.** When you ask to close a gap as resolved, or ask for an internal attestation, board report, audit response, regulator response or any other output that certifies compliance, the skill has Claude read your Role under `## Who's using this` in `~/.claude/plugins/config/claude-for-legal/regulatory-legal/CLAUDE.md`.

**2. Take the brief.** If you are a non-lawyer and have not yet consulted an attorney, the skill supplies a brief with six parts:

- the gap itself: the requirement, its source and what the policy diff found
- what the proposed resolution covers and what it leaves out
- any residual gap or ambiguity
- open questions and unresolved points
- what could go wrong
- what to ask the attorney

**3. Read the risks.** The brief names three: an overbroad certification, a residual obligation that remains unresolved, and an inconsistent prior position.

**4. Put the suggested questions to the attorney.** Ask whether the gap is truly closed, whether it should be risk-accepted with a rationale instead, and whether outside counsel needs to concur.

**5. Find a lawyer if you have none.** The skill calls the professional regulator's referral service the fastest starting point. That means the state bar in the US, and the SRA or Bar Standards Board in England & Wales. In Scotland, Northern Ireland, Ireland, Canada or Australia it means the Law Society. Elsewhere, use your jurisdiction's equivalent.